**Activity totals per RBAC group**

Adding up per-group activity rows can give a number higher than the organization's total, because a person who held several RBAC groups during a UTC day is attributed to each of them. These aggregate rows replace the usual per-member rows, include the group id as an extra field, and page with `next_page` like ungrouped results. A Claude Enterprise organization requests them from the Claude API's List User Activity endpoint with `group_by[]=rbac_group_id`. No other grouping dimension is accepted there; sending one yields a 400.

```http
GET /v1/organizations/analytics/users?date=2026-02-10&group_by[]=rbac_group_id
```